**Q: If I leave the tunnel ID blank in the MCP tunnel Helm chart, I get a new tunnel no matter how I authenticate, right?**

Only with programmatic access, the mode in which the chart authenticates to the Tunnels API through Workload Identity Federation. There, an empty ID tells the setup hook to create a tunnel during install:

```yaml
tunnel:
  id: ""
```

Putting a `tnl_...` ID in `tunnel.id` attaches the chart to a tunnel that already exists in the Claude Console instead.

Manual provisioning has no auto-create option. It always begins with a tunnel you created in the Console, and besides the tunnel ID you need that tunnel's token and its tunnel domain. MCP tunnels on Claude Platform are in research preview.